**Is computer use support the same on Google Cloud as on the Claude API?**

*We're switching. Same models?*

Yes. The Claude API, Claude Models on Google Cloud (Anthropic managed and Google managed), and Microsoft Foundry (hosted on Anthropic) share one list for the computer use tool, which gives Claude screenshot, mouse, and keyboard control through the Messages API.

- **Available:** Claude Fable 5.2, Mythos 5.2, Fable 5.1, Mythos 5.1, Fable 5, Mythos 5, Opus 5.6, Opus 5.5, Opus 5, Opus 4.8, Sonnet 5.6, Sonnet 5.5, Sonnet 5, and Haiku 5.5.
- **Beta:** Claude Opus 4.7, Opus 4.6, Opus 4.5, Sonnet 4.6, and Haiku 4.5, each of which needs a beta header.

Foundry hosted on Azure has a separate, shorter list.